**Someone pasted `https://docs.abc123.tunnel.anthropic.com/mcp` as a sample tunnel connector address. What are the pieces, and can our three servers share it?**

The URL has three parts: `docs` is the route name, `abc123.tunnel.anthropic.com` is the tunnel domain, and `/mcp` is the MCP server's path. For your own Claude Enterprise MCP tunnel, copy the domain from the tunnel's page in claude.ai, put the route name and a dot in front of it, and append the path that the server uses. Your three servers can't share one connector. Each MCP server reached through the tunnel needs one custom connector, so you build three URLs, each from the route name and path for that server.